When your own bucket fails Anthropic's check under the Enterprise Frontier Safeguards beta, which inbox should you search? If the organization is on Claude Models on Google Cloud (Anthropic managed) or Claude Platform on AWS, look to whoever completed the organization's setup, since the message usually goes there. Otherwise Anthropic usually emails the organization's members who can manage encryption keys.